**Telling a real accuracy drop from a normal night**

Scores from a nightly graded sample of a Claude application's real requests move around somewhat, and ordinary movement shouldn't trigger an alert. A fall of more than two standard deviations exceeds what a typical night produces, so that makes a sensible initial trigger for drift monitoring, to be adjusted to suit your traffic. The fall is measured against the average of recent nights' scores, a figure known as the trailing baseline.